# Three Ways the Analyst Handoff Records Gaps and Provenance

The analyst handoff template belongs to the prospect-intake skill in Claude for Financial Advisors, Anthropic's plugin for Claude Cowork. It is titled "[Prospect Name] — Analyst Handoff", shows a prepared date and an advisor name, and is labeled "Internal use only — not for prospect distribution". According to its footer, it does not route through /compliance. Three devices in it tell an analyst what is missing, what is flawed and where a figure came from.

| Device | Where it appears | What it records |
|---|---|---|
| Placeholder text | Per-Account Line Items | A field the file does not show |
| Flag | Data Quality Flags | A problem with an account or line item |
| Source entry | Inferred vs. Read | The origin of a figure |

**The placeholder** is the fixed phrase "— not shown on file provided". It stands in for a missing custodian/provider, statement/export date, share quantity, value, cost basis or fee.

**The flag** is one of four types: illegible/partial scan, missing cost basis, stale statement date, or duplicate account. Each row of the Data Quality Flags table pairs an account or holding with its flag and a note that supplies detail.

**The source entry** applies to an account, a holding or a value, and it takes one of three forms. The figure was read off a file, which is cited. Or it came from a tool's record of a conversation, identified by tool and date. Or it was inferred, in which case the entry explains how.

Cost basis is covered by two of these devices: the holdings table has a placeholder for an absent amount, and the flags table has a missing cost basis flag.